A university's finance team has a chargeback tool that loads Claude Enterprise spending into a database table. The columns for model, product and context window all forbid empty values. In late December 2026 the load job begins crashing on certain rows.

The schema is too strict for the current reports. Claude Enterprise cost and usage reports can have `null` in three fields: `model`, `product` and `context_window`. This applies to data from November 1, 2026 (UTC), and it holds in both the Usage and Cost Analytics API and the Claude Enterprise Analytics API. The change was announced on December 22, 2026. The developer should update the integration to accept `null` in all three fields. In this tool, that means allowing empty values in those columns and making sure that the code which groups spending by model or product keeps such rows in its totals.